When an installed SDK or `ant` CLI offers no way to create a Claude Managed Agents session whose agent continues during tool calls, the version may be too old: older releases lack the `async_tools` field, and the latest one has it. The code that serves tool calls may need attention too. Setups that use `EnvironmentWorker` or the session tool runner for that job should update it first, and only then enable async tools.